Having been burned by starter repositories whose instructions don't match the code, a backend engineer at a grocery delivery startup wants a verdict from a team that has already built an agent itself. Zomato gave one about Anthropic's commerce blueprint, a repository of working shopping and merchant agents on Claude. Its engineers had the blueprint running with no blockers, Zomato reported, and "the setup worked exactly as documented." Zomato said the practices the blueprint bakes in, "from tool iteration limits to prompt caching," are the ones it recognized from building Zomato's own agent. Its prediction was that teams standing up their first agent on Claude will skip weeks of trial and error. The testimonial appears in Anthropic's article "Building commerce agents with Claude."